**Our client wrapper hardcodes both beta names. The ops team is taking self-hosted Claude Managed Agents down to 0.17 tonight. Do I need to touch my code?**

Yes. If your wrapper sends this header on every call, change it for the rollback:

```
anthropic-beta: managed-agents-2026-04-01,self-hosted-2026-12-01
```

Releases 0.17 and earlier refuse the `self-hosted-2026-12-01` beta on environment requests and on skill requests, so clients that point at such a server have to stop sending it.

When you give an agent access with workload authorization grants (beta), only one request needs `self-hosted-2026-12-01`: the one that adds a `wag` credential to a vault. Release 0.17 has no grants, so that reason for sending the beta doesn't apply on it.